**New to MCP here. Can Claude use tools from two different MCP servers in one API call, or do I need a request per server?**

One Messages API request can reach several servers through the MCP connector (beta, enabled with one `mcp-client` header such as `mcp-client-2026-11-21`). Add a definition for each server to `mcp_servers`, then add a matching `mcp_toolset` entry for each one to `tools`. The relevant parts of the request body look like this:

```json
{
  "mcp_servers": [
    {"type": "url", "url": "https://mcp.example1.com/sse",
     "name": "mcp-server-1", "authorization_token": "TOKEN1"},
    {"type": "url", "url": "https://mcp.example2.com/sse",
     "name": "mcp-server-2", "authorization_token": "TOKEN2"}
  ],
  "tools": [
    {"type": "mcp_toolset", "mcp_server_name": "mcp-server-1"},
    {"type": "mcp_toolset", "mcp_server_name": "mcp-server-2"}
  ]
}
```

Each definition has its own `type`, `url`, `name` and `authorization_token`. The `mcp_server_name` in a toolset repeats the `name` of the server it covers.